**Writing a query rule in Go for an Agent Proxy request hook**

The self-hosted Agent Proxy gives its request hook, the `request` executable that runs ahead of Anthropic's check, each request on standard input. The first line looks like this:

```
GET https://git.example.com:443/org/repo/info/refs?service=git-upload-pack HTTP/1.1
```

The target is absolute, with scheme, host and port. The host has been lowercased, has no trailing dot, and uses punycode (`xn--`) when the name is international. The query carries real values, including those of redacted parameters.

To parse it as the proxy forwards it, work on bytes, break lines only at CRLF, and break the request line only at the ASCII space.

Some queries mean different things to different servers, so a query rule rejects them ahead of parsing: those with a raw `#` or `;`, a byte above `0x7F`, or a broken percent escape. The query then goes to `url.ParseQuery`, and an error there blocks the request. A rule on a given parameter, `service` in this example, also blocks a query that repeats it.

```go
func block(msg string) {
	fmt.Fprintln(os.Stderr, msg)
	os.Exit(2) // the session receives a 403 with msg
}

func isHex(c byte) bool {
	return c >= '0' && c <= '9' || c >= 'a' && c <= 'f' || c >= 'A' && c <= 'F'
}

func checkQuery(q string) {
	for i := 0; i < len(q); i++ {
		c := q[i]
		if c == '#' || c == ';' || c > 0x7F {
			block("ambiguous query")
		}
		if c == '%' && (i+2 >= len(q) || !isHex(q[i+1]) || !isHex(q[i+2])) {
			block("broken percent escape")
		}
	}
	values, err := url.ParseQuery(q)
	if err != nil {
		block("unparsable query")
	}
	if len(values["service"]) > 1 {
		block("repeated parameter")
	}
}
```